**Keeping Zoom debugging apart from live users**

Testing and debugging a Zoom integration is one job, and serving live users is another. The Zoom plugin in Anthropic's knowledge-work-plugins repository handles the split by advising two distinct Zoom Marketplace apps in every case, each carrying a Client ID and Secret of its own. Its testing guide suggests labels that make the role obvious: "MyApp - Development" for testing, and "MyApp - Production" for the live deployment. The practice is described under the heading "Create Separate Apps".